**Knowing when to use a skill without loading all of it**

Claude needs to recognize when a skill applies, yet the whole skill does not have to be in context for that. According to Anthropic's engineering blog, a skill's metadata supplies just enough information for the decision. That metadata is the YAML frontmatter, where the `description` field says what the skill does and when to use it. Anthropic's guide to building skills for Claude describes this arrangement as the first level of progressive disclosure.